A gold answer, also called a reference solution, is a known-good response shipped with an eval case. Every case in an eval of a Claude application should have at least one, and it must actually pass the grader. To spot-check this, feed the reference to the grader as if it were a model output and confirm the pass. The check matters most for cases with a 0% pass rate across all variants, which are broken more often than they are hard.